The `review-pr` command of the pr-review-toolkit plugin tells Claude to work out the scope of a review before launching any agents. Claude is to check git status to identify changed files, list the modified files, check whether a pull request already exists, and identify the file types to decide which reviews apply. Two shell commands are named for this:

```
git diff --name-only
gh pr view
```

By default, the plugin's review agents analyze the git diff.